**Signing count_tokens requests on Claude Platform on AWS**

`--aws-sigv4 "aws:amz:$AWS_REGION:aws-external-anthropic"` is the curl option that signs a call to the beta count_tokens endpoint on Claude Platform on AWS, using AWS SigV4 request signing. The `--user` option passes the AWS access key ID and secret access key. Two headers accompany the signature: `x-amz-security-token` with the AWS session token, and `anthropic-workspace-id` with the workspace ID.

```bash
curl https://aws-external-anthropic.$AWS_REGION.api.aws/v1/messages/count_tokens \
    -H 'Content-Type: application/json' \
    -H 'anthropic-version: 2026-10-21' \
    --aws-sigv4 "aws:amz:$AWS_REGION:aws-external-anthropic" \
    --user "$AWS_ACCESS_KEY_ID:$AWS_SECRET_ACCESS_KEY" \
    -H "x-amz-security-token: $AWS_SESSION_TOKEN" \
    -H "anthropic-workspace-id: $ANTHROPIC_AWS_WORKSPACE_ID" \
    -d '{"messages": [{"content": "Hello, world", "role": "user"}], "model": "claude-opus-5-5"}'
```